**Q: What does Zapier charge for, and when do I see the cost?**

According to the Zapier reference in the build-connector skill of Anthropic's Small Business plugin, Zapier bills per task. A task is roughly every `execute_zapier_*_action` call that runs, a pattern that covers the two tools Claude uses to run actions in a connected app: `execute_zapier_read_action` for searches and reads, and `execute_zapier_write_action` for writes and creates. On timing, the reference says the cost estimate goes in front of the business owner before any build, so the expected bill is presented before the connection is set up rather than afterward.